Which audit log will record a given API route? On Claude Models on Google Cloud (Anthropic managed), each route belongs to either Data Access logs, which are off by default, or Admin Activity logs, which are always on. Both appear in Cloud Audit Logs under the `claude.googleapis.com` service. Audit log types by route are listed, together with the offering's permissions and roles, in the IAM permissions reference at https://platform.claude.com/docs/en/api/claude-models-on-google-cloud-anthropic-managed-iam-permissions. Some organization-level routes covered by Admin Activity logs aren't listed there.